An events coordinator named Rafael wants a one-page recap of each finished webinar-style Zoom meeting: its title, timing, length and attendee breakdown. His developer can build it on `getMeetingUsage` from the Zoom plugin's minutes-calculation guide, which combines the Reports API meeting and participant responses into one object.

```javascript
return {
  meetingId: meetingId,
  topic: meeting.data.topic,
  startTime: meeting.data.start_time,
  endTime: meeting.data.end_time,
  hostMinutes: meeting.data.duration, // Meeting duration in minutes
  totalParticipantMinutes: Math.round(totalParticipantMinutes),
  participantCount: participants.data.participants.length,
  participants: participantMinutes
};
```

`hostMinutes` is the meeting's length, and `totalParticipantMinutes` is everyone's time added together and rounded. Each item in `participants` holds a `name`, an `email` taken from the report's `user_email` field, and `durationMinutes`, which gives Rafael his attendee table.